`headers` is the dictionary passed to `.proxied(headers:)` in Claude for Foundation Models, the beta Swift package that makes Claude available in Apple's Foundation Models framework. Its entries travel with every request so that your proxy can authorize the caller. Pass `[:]` when the proxy requires no headers. The dictionary does not hold the proxy's address, which is the separate `baseURL` argument of `ClaudeLanguageModel`.

```swift
ClaudeLanguageModel(
  name: .sonnet5,
  auth: .proxied(headers: ["X-App-Token": "..."]),
  baseURL: URL(string: "https://api.example.com/claude")!
)
```